**Recovering from a buffer error without a saved session ID**

What to do about a missing session ID after a `CLIJSONDecodeError` in the Python Claude Agent SDK depends on how the app is used. If it serves several users, the user whose ID was lost gets a new session, while users with stored IDs are restored through `resume`. If it handles just one conversation at a time, it can return to the latest session in the working directory with no ID at all. Alongside a larger `max_buffer_size`, the setting for that single-conversation case is `continue_conversation=True`.